**Mapping a multi-asset wallet to inventory accounts on Tres Finance**

A wallet holding several asset types may need each one booked to a different inventory account. Where inventory is kept per wallet, an ERP rule can pair the wallet with an asset class, and a second rule keyed on the wallet alone points to that wallet's default account.

Wallet + asset: `wallet=0x... + asset_class=Ether → inventory_account=<ETH account>`

Catch-all per wallet: `wallet=0x... → inventory_account=<default for this wallet>`

The `asset_class` part is optional; `wallet` is the primary condition. These patterns make up `by_wallet` mode in tres-erp-rule-suggestions, a TRES Finance plugin skill.